The cloud administrator at a game studio is creating a bucket to hold data from its in-game support assistant. When the template asks for an organization ID, he reaches for the one in his AWS Organizations console.

That is the wrong ID. In the Enterprise Frontier Safeguards (EFS) CloudFormation template, `OrganizationId` means the Anthropic organization ID, entered exactly as it was given. Its format is 1 to 128 lower-case letters, digits, `.`, `_` and `-`, beginning and ending with a letter or digit; a lower-case hyphenated UUID qualifies.

The value matters because the IAM roles the stack creates demand an external ID derived from it on every assume-role call. Deployed with any other value, the roles are unusable to Anthropic. He passes the Anthropic ID as `OrganizationId=...` under `--parameter-overrides` in the `aws cloudformation deploy` command.